A hotel group's reservations team uses Claude all day to look up bookings on an internal server. The platform engineer has drafted a midnight plan for changing credentials: cancel the old token, then hurry to roll out the new one. He assumes only one can exist at a time.

That assumption is wrong for an MCP tunnel in Claude Enterprise. A single tunnel can hold several connect tokens and several certificate authorities (CAs), so old and new credentials can overlap.

The correct order reverses his draft. He deploys the new connect token or CA first. Only then does an Owner or Primary Owner revoke the old one, by opening the tunnel's page from **Organization settings > Tunnels** in claude.ai and choosing **Revoke** in that credential's three-dot menu.